A private equity vice president has a house layout that his partners expect for every peer valuation, and he has uploaded last quarter's version. He wants to know whether Claude will follow it or fall back on its own defaults.

His file wins. In the comps-analysis skill from Anthropic's anthropics/financial-services repository, which builds comparable company analyses, user-provided examples and explicit preferences always take precedence over defaults. This fits the skill's core principle, which is to use template principles, namely clear structure, statistical rigor and transparent formulas, while varying execution based on context. The skill states the goal as "institutional-quality analysis, not institutional-looking templates". In practice Claude is directed to adopt the vice president's example and stated preferences, and to bring the structure, rigor and visible formulas into that format.